**Q: Our helper script hands out one Tavily key for Claude Desktop's built-in web search. Since it's in a script and not the config, users can't get at it, correct?**

They can. In Claude Desktop on third-party (3P), when `headersHelper` (the executable that prints the auth header) returns one shared hosted-vendor key, every device holds that same key and a local user can extract it.

Take the key from a vendor account or team reserved for Claude Desktop alone, which confines the exposure to billing abuse on that key. In regulated environments, set spend caps and rotate the key on a schedule, or have `headersHelper` fetch a per-user key. Tavily and Exa both support per-user or per-team keys.